**Q: A web request in our PHP app hung far longer than we allow while waiting on Claude. The client has `requestOptions: ['timeout' => 10.0]`. Wrong units, maybe milliseconds?**

Units aren't the problem. The Claude API PHP SDK doesn't enforce the `'timeout'` option, so by itself it does nothing whatever value you give it. The limit has to be set on the HTTP client, which you hand to the SDK as the `'transporter'` option:

```php
use Anthropic\Client;
use GuzzleHttp\Client as GuzzleClient;

$client = new Client(requestOptions: [
    'transporter' => new GuzzleClient(['timeout' => 10.0]),  // seconds
]);
```

Guzzle's value is in seconds. An attempt that times out is retried (`'maxRetries'` defaults to 2), so the call as a whole can last the timeout times (`maxRetries` + 1), plus backoff.